**Got any tested wording to trim Claude Opus 4.8's replies? It over-explains to our engineers, who already know the basics.**

Start with a general instruction like this example:

```text
Provide concise, focused responses. Skip non-essential context, and keep examples minimal.
```

Over-explaining is a specific kind of verbosity, and you can add further instructions aimed at it or at any other pattern you notice. How you frame them matters. Positive examples, which show Claude Opus 4.8 communicating at the level of concision you want, tend to be more effective than negative examples or lists of things to avoid. For your engineers, include a sample question paired with a tight answer of the kind you'd like to see.